**`CrossSiteScripting_Body` and Claude Code gateway traffic**

`CrossSiteScripting_Body` is the AWS WAF managed rule that can block Claude Code requests on their way to an organization's LLM gateway, because Claude Code prompts contain XML-style tags and source code. On nginx with ModSecurity, the equivalent OWASP CRS body rules have the same effect. In either setup the fix is to exempt the gateway's `/v1/messages` path from request-body inspection, so that the web application firewall (WAF) stops answering those requests with an HTML `403`.